Organization settings > Billing is where an owner of a Claude Team plan updates the organization's billing details. Changes made there apply to future invoices only and first appear on the next invoice. Once an invoice has been issued, Anthropic cannot edit, correct or reissue it. This rule covers Team plans purchased directly on the web.